**Rule events and credential events in Claude Tag: the excluded values**

Rule events such as `ccr_agent_proxy_rule_updated` and credential events such as `ccr_agent_proxy_credential_created` describe changes to the domain entries and credentials of a Claude Tag Bundle. None of them holds a secret. None holds the text of a path prefix or a path pattern either. A rule event offers `path_pattern_count`, the number of path patterns, without their wording. These Activity Feed events are recorded while the Compliance API is on. The Claude Tag API is in beta and is available only to Claude Enterprise organizations.